**A pairing session on where EFS setup starts**

*Two engineers are preparing to offer Enterprise Frontier Safeguards (EFS) to their company's customers. EFS sends safety data to a bucket held by the company or the customer.*

**Priya:** I see three paths. Do we need three setups?

**Tomás:** No, there is one organization setup that we do once: terms, bucket and workspaces. After that, either we hold the key and bucket for a promptable offering, we hold them for a non-promptable one, or the customer holds them. Promptable means end users can send open-ended prompts and get open-ended output.

**Priya:** Ours came out non-promptable, and we hold everything. Can we skip customer eligibility checks?

**Tomás:** On Claude Platform we can, and it's the only path that allows it. One user profile, the API record that identifies the requests, covers our whole application.

**Priya:** Our second deployment is on Claude Platform on AWS. Does the same apply?

**Tomás:** That counts as a cloud platform, so we ask our account team before using that path. Its setup also differs. The main steps target Claude Platform, while Claude Platform on AWS follows "Setup on other platforms," as does Claude Models on Google Cloud (Anthropic managed).

**Priya:** What about Amazon Bedrock?

**Tomás:** It has its own guide for applying and setting up. Claude Models on Google Cloud (Google managed) likewise has separate Google Cloud steps.

**Priya:** And if we land somewhere else entirely?

**Tomás:** On any other platform where EFS can be offered, we go to the cloud provider's account team. We also confirm our model each time, because EFS for customer traffic is a beta on select models.